**Do I have to drop down to raw HTTP for Claude API fields the Java SDK doesn't model yet?**

*We need to send one undocumented option and read one undocumented value back. I was about to hand-roll a client.*

Stay with the Anthropic Java SDK; it handles undocumented and not yet supported parts of the Claude API in both directions. On the request side there are three methods, one per location:

- `putAdditionalHeader` sets an extra header.
- `putAdditionalQueryParam` sets an extra query parameter.
- `putAdditionalBodyProperty` sets an extra property in the request body.

On the response side, `_additionalProperties()` gives you the undocumented properties that came back. The SDK's typed methods remain the convenient path for everything in the documented API.